# Code review: a product-extraction schema for Claude JSON outputs

A developer submitted this raw JSON Schema for Claude structured outputs with `claude-sonnet-5-6`. The parsing code took the second value of the result as the brand.

```json
{
  "type": "object",
  "properties": {
    "name": { "type": "string" },
    "brand": { "type": "string" },
    "specs": { "type": "object", "additionalProperties": false }
  },
  "required": ["name", "specs"],
  "additionalProperties": false
}
```

**Comment 1: `specs` can never hold data.** It has no `properties`. The Claude API will take the schema without complaint, yet Claude's only legal output for the field is `{}`. Claude is confined to keys that the schema names, since `additionalProperties` has to be `false`. Spec names vary by product, so model them as an array of key/value items.

**Comment 2: the parser depends on position.** In JSON outputs, required properties follow the order of `properties`. `brand` is optional, and with most schemas an optional property can land anywhere. Look values up by key.

**Comment 3: make `brand` required and nullable.** To avoid losing values on any model, good practice is to require every property and permit `null` where the input might lack a value. If this schema is also used on Claude 5.5 or earlier models, note that nullable properties there count toward the limit on union types.

The revised schema:

```json
{
  "type": "object",
  "properties": {
    "name": { "type": "string" },
    "brand": { "type": ["string", "null"] },
    "specs": {
      "type": "array",
      "items": {
        "type": "object",
        "properties": {
          "key": { "type": "string" },
          "value": { "type": "string" }
        },
        "required": ["key", "value"],
        "additionalProperties": false
      }
    }
  },
  "required": ["name", "brand", "specs"],
  "additionalProperties": false
}
```